**Are the API's Excel and PowerPoint Skills different from what Claude uses in its interface?**

*Question:* I assumed the Excel, PowerPoint and PDF Skills that I can call through the API were a separate thing from whatever makes files when I chat with Claude. Two different systems, right?

*Answer:* No, they are the same Skills. The Claude Cookbook notebook "Claude Skills for financial applications", published October 15, 2025, states that the Excel, PowerPoint and PDF Skills it calls through the API are the ones that power Claude Creates Files. Claude Creates Files is the feature that lets Claude create professional financial documents directly in the interface. When that notebook's Python code asks for a dashboard workbook with the `xlsx` skill, it draws on the same Excel Skill that sits behind file creation in the interface.